**Briefing: Supporting a Zoom Backend Integration with Token Failures**

Engineers who support a backend Zoom integration can draw on the Token + Scope Playbook, a troubleshooting file in the Zoom plugin that appears among the partner-built plugins of Anthropic's knowledge-work-plugins repository. Its diagnosis runs in this order:

1. Identify the OAuth app type.
2. Verify the `me` keyword rules.
3. Confirm that scopes match the endpoint.
4. Check token expiry and refresh.
5. Confirm the token's account and app.

This briefing concentrates on the last two steps as they apply to Server-to-Server (S2S) OAuth, the Zoom app type intended for backend automation.

**Expiry.** Access tokens from S2S OAuth apps expire quickly. The playbook's recommendation has two parts: perform the refresh on the server, and cache the token with a buffer.

**Origin of the token.** Where tokens come from several accounts, or from several environments such as dev, stage and prod, the playbook notes that mixups happen. To establish which account and app a token belongs to, it says to ask the person reporting the problem for three details:

- the type of app
- the account id, in human-readable form
- the exact endpoint that is being called